**Q: At our company HR leads investigations and legal just advises. Does that change anything when opening a matter with the employment-legal plugin?**

It changes things at the very start. The internal-investigation skill in Anthropic's claude-for-legal repository tells Claude to confirm, before opening a matter, whether the investigation is attorney-directed. The skill names two situations where it is not: HR runs the investigation with legal in an advisory role, or the investigation was not initiated at the direction of counsel for the purpose of obtaining legal advice. In either situation, the skill says, the privilege analysis changes materially and its default labeling may be misleading. Your arrangement matches the first one, so Claude is instructed to flag the question to the attorney before creating any log or file.